Moving a Messages workload from the first-party Claude API to a cloud platform lowers the size ceiling from 128 MB to 32 MB or less. The 32 MB figure covers Messages and Token Counting requests on Microsoft Foundry, Claude Platform on AWS, and Claude Models on Google Cloud (Anthropic managed). A 30 MB limit applies on the partner-operated Claude Models on Google Cloud (Google managed). The tightest limit, 20 MB, belongs to partner-operated Amazon Bedrock. Confirm current values in the target platform's documentation before migrating.